Finance at a cloud-backup company wants to know whether answering Anthropic's alerts about flagged Claude messages justifies paying for an overnight rotation. The engineering lead can settle it with one lookup: did the company confirm the program requirements when it accepted the terms? Under Enterprise Frontier Safeguards (beta), these alerts concern Safety Cases, which Anthropic expects to be rare.

If the company confirmed them, it responds to Anthropic's alerts within 48 hours and reports back within 7 days. If it also applied in the Verification Portal, its security contact has to be reachable 24/7 for these alerts.

If the company didn't confirm them, Anthropic doesn't ask for 24/7 coverage, and the time to respond is measured in days, not hours. Sending alerts to a queue that someone checks every working day fits that case, with no overnight rotation asked for.